`IZoomVideoSDKDelegate` is the callback interface of the Zoom Video SDK on Windows. The Session Join Pattern example in the partner-built Zoom plugin for Claude states that it has 80+ pure virtual methods and that all of them must be implemented, even if the bodies are empty. A delegate class such as `MyDelegate` therefore writes logic for the events it needs and supplies empty overrides for the others, such as these three:

```cpp
void onProxyDetectComplete() override {}
void onHostAskUnmute() override {}
void onCameraListChanged() override {}
```